**Which model and MCP servers a Managed Agents session shows**

The model ID `claude-opus-5-5`, an effort of `{"type": "low"}`, a speed of `"standard"` and an inference geo value are grouped in one object in the example Managed Agents session, under the keys `id`, `effort`, `speed` and `inference_geo`. That object is `agent.model`. MCP servers reached by URL appear separately, as entries with `name`, `url` and `type: "url"`, in `agent.mcp_servers`. Both come from the example response of Get Session, the beta Claude API endpoint `GET /v1/sessions/{session_id}`.